Beatriz, who owns a dog-boarding kennel, has said she never wants the operating account to drop under a certain amount. This week the bills that are due would push it lower than that.

Anthropic's Small Business plugin covers this in its ap-processor skill, which calls that amount the owner's stated floor. If a proposed payment run, the batch of bills to be paid together, would take the balance below the floor, Claude is told to say so before asking for approval and to offer a trimmed version.

There is a condition on the trimmed version. The skill forbids presenting a smaller run without explaining what was held back, because "the owner needs to know a vendor is waiting." If her feed supplier's bill is the one set aside to protect the floor, Beatriz should be told that the full run breaches her floor and that this supplier is waiting.